The Discord Developer Portal (https://discord.com/developers/applications) is where you create the bot for the Claude Code Discord channel, a research preview plugin that pushes Discord messages into a running session. Click **New Application** and name it. In the **Bot** section, create a username, click **Reset Token** and copy the token. Then, in the bot's settings, scroll to **Privileged Gateway Intents** and enable **Message Content Intent**.